Compilation fails on a print shop's quoting service. Its developer imported the class for uploading artwork specs, assumed that the class for attaching them to a Claude agent's run lived alongside it, and typed the same package name for both.

The file classes for Claude Managed Agents are split across two beta packages in the Anthropic Java SDK. `FileUploadParams`, used to upload a file, and `FileListParams`, used to list files, are in `com.anthropic.models.beta.files`. `BetaManagedAgentsFileResourceParams`, which describes an uploaded file attached to a session (one run of an agent), is in `com.anthropic.models.beta.sessions`.

```java
import com.anthropic.models.beta.files.FileListParams;
import com.anthropic.models.beta.files.FileUploadParams;
import com.anthropic.models.beta.sessions.BetaManagedAgentsFileResourceParams;
```

With those imports, the service uploads the spec through `client.beta().files().upload(...)`, passes the returned `file.id()` to `.fileId(...)` on the resource builder, and later finds the session's files through `client.beta().files().list(...)`.